**Q: My rule of thumb has been POST means `create` and DELETE means `delete`. Does that hold for skills on Claude Models on Google Cloud (Anthropic managed)?**

It holds for the skill itself and breaks for its versions:

| Route | Permission |
| --- | --- |
| `POST /v1/skills` | `skills.create` |
| `DELETE /v1/skills/{skill_id}` | `skills.delete` |
| `POST /v1/skills/{skill_id}/versions` | `skills.update` |
| `DELETE /v1/skills/{skill_id}/versions/{version}` | `skills.update` |

`skills.create` and `skills.delete` each authorize just that one route. Adding or removing a version needs `skills.update`, and a caller without it receives an HTTP 403 error even while holding the other two. `roles/claude.user` and `roles/claude.admin` include all three permissions, and `roles/claude.viewer` includes none.